Kofi, a site reliability engineer, reuses a long launch command from his shell history and wants to see at a glance which outside message sources he named for this Claude Code session. The answer sits just below the startup banner. When Claude Code starts with `--dangerously-load-development-channels`, a dim notice there lists the channels that were passed. A channel is an MCP server that pushes events into the session, and the feature is in research preview. For `claude --dangerously-load-development-channels server:webhook`, the notice reads:

```text
Channels (experimental) messages from server:webhook inject directly in this session · restart without --dangerously-load-development-channels to stop
```

The line shows up after he accepts the startup dialogs. It names the entry he passed, `server:webhook`, and tells him how to turn the messages off: restart Claude Code without the flag.